A radio station uses Claude for three things: show notes, a listener text line, and ad copy drafts. Each has its own API key. The station manager wants spending split by purpose, and the developer is about to add token-logging code to all three programs.

The Developer Console can already produce that split. On December 4, 2024, Anthropic added the ability to group by API key on both the Usage page and the Cost page.

Because each program has a separate key, grouping by API key gives one line per purpose. The Cost page answers the manager's spending question, and the Usage page shows how consumption divides among the three programs. The breakdown follows keys, so two programs sharing a single key would appear together.